A longtime customer reorders a shaft the shop has made many times, and the estimator says to price it the same as last time.

With the rfq-to-quote skill in Claude for Manufacturing, a repeat part that has a current routing gets no estimating model, but it still stops at Gate 3, where the estimator confirms the operation list and tolerance reading. The reason is that the routing or the drawing may have changed since the last job. A different rule applies when the only routing on file belongs to an earlier revision. That routing is superseded: step 7, the design step, runs as though there were no routing at all, and the old routing is shown to the estimator but never priced.